A member of a Claude Enterprise organization can share their own plugin with everyone, with a group, or with one named member. The Plugins API labels those three audiences `organization`, `rbac_group` and `organization_member`. An administrator who wants to see them for a given member-owned plugin, with the latest `granted_at` first, can narrow the results using the `target_type` filter. The call needs the `read:plugins` scope on an Enterprise Admin API key, and its path is `GET /v1/organizations/plugins/{plugin_id}/shares`.